For referrals in a partner program, a set of five tools is available to Claude through one marketplace plugin. Two of the tool names contain the word outbound: `get_outbound_form` and `send_outbound_referral`. The remaining three are `referrals`, `submit_referral` and `resolve_referral`. The plugin that supplies this referral set is EULER, whose stated purpose is managing a partner program and accessing a Partner Data Lake with Claude.